Printing the top-level items of Claude's reply shows a furniture maker's developer nothing that identifies the cut-list workbook Claude was asked to build. He assumes no file was made.

The identifier is nested deeper. For files generated by an Agent Skill, the Claude Messages API places each `file_id` inside code-execution tool result blocks. Start at a block of type `bash_code_execution_tool_result`. Its content has the type `bash_code_execution_result`, and that object's `content` list holds `bash_code_execution_output` blocks, each carrying one `file_id`. This Python SDK function walks the three levels:

```python
def extract_file_ids(response):
    file_ids = []
    for item in response.content:
        if item.type == "bash_code_execution_tool_result":
            content_item = item.content
            if content_item.type == "bash_code_execution_result":
                for file in content_item.content:
                    file_ids.append(file.file_id)
    return file_ids
```

The returned IDs are references. Downloading the workbook itself takes a Files API call.